**Which field should I key on when storing Purview labels from Claude?**

Use `label_id`, the label's GUID. It's the one field present on every entry of the `labels` array in the Claude Compliance API (beta, Claude Enterprise):

```json
{
  "label_id": "1e5447a7-0548-4856-b1af-4c253c3ad016",
  "entra_tenant_id": "f44a5b26-9898-45b5-9cf1-e62a1a758d3c",
  "set_at": "2026-09-30T14:02:11Z",
  "has_protection": false
}
```

Make `entra_tenant_id`, `set_at`, `has_protection`, and `label_name` nullable columns, since each can be `null` or absent. `label_name` is a poor key for a second reason: it's the name stored in the file and can differ from the display name in Microsoft Purview. For display names, list your labels in Microsoft Purview and match them on `label_id`.